For a podcast directory's Go backend, Claude extracts episode details from show notes. The developer already sends a plain JSON schema with the properties `episode_title` and `has_guest`, and she wants the answer in a typed Go value she can store.

That request uses structured outputs, which make the Claude API's response conform to the schema. The JSON comes back in a text content block. In the Claude Go SDK, she loops over `message.Content`, runs a type switch on `block.AsAny()`, and unmarshals the `Text` of the `anthropic.TextBlock` case:

```go
type Episode struct {
	Title    string `json:"episode_title"`
	HasGuest bool   `json:"has_guest"`
}

// message is the result of client.Messages.New(...)
for _, block := range message.Content {
	switch variant := block.AsAny().(type) {
	case anthropic.TextBlock:
		var episode Episode
		json.Unmarshal([]byte(variant.Text), &episode)
		fmt.Printf("%#v\n", episode)
	}
}
```

The struct's `json` tags match the schema's property names, which is how `episode_title` ends up in the `Title` field.